Before approving a Claude apps gateway rollout, an observability engineer at an online retailer asks two questions. Will she have to buy a particular monitoring product to receive Claude Code usage data? And does she need a converter between wire formats?

No specific product is required. Claude Code exports telemetry using OpenTelemetry Protocol (OTLP) over HTTP, and the Claude apps gateway relays it verbatim to each configured destination. The gateway relays both the protobuf and JSON encodings of OTLP, and any OpenTelemetry-compatible backend works as a destination. She lists the backend her team already runs under `telemetry.forward_to` in `gateway.yaml`:

```yaml
telemetry:
  forward_to:
    - url: https://otlp.vendor.example.com
      headers:
        api-key: ${VENDOR_API_KEY}
```

The URL uses `https://` and omits `/v1/metrics`, since the gateway appends the signal path. With no signal switches set, this destination receives metrics only.